**The user profile ID check and where it runs**

The user profile ID check validates the `uprof_` ID that attributes a request to an end customer. It runs on every request on the Claude API, Claude Platform on AWS, Claude Models on Google Cloud (Anthropic managed), and Microsoft Foundry deployments hosted on Anthropic. A failed check returns a `400` error of type `invalid_request_error`. One cause of failure is a malformed ID, such as this one:

```text
anthropic-user-profile-id: not-a-profile
```